To define a Claude Managed Agents agent on Amazon Bedrock as code, a Terraform configuration must supply three things: an IAM role that the agent's sessions can take (`execution_identity`), a model identifier (`model`) and a name that people can read (`name`). They go into the `anthropic_beta_bedrock_agent` resource of the public-beta Anthropic Terraform provider, published as `anthropics/anthropic`.

```terraform
resource "anthropic_beta_bedrock_agent" "example_beta_bedrock_agent" {
  name  = "My First Agent"
  model = { id = "us.anthropic.claude-sonnet-5-5" }
  execution_identity = {
    aws_role = { role_arn = "arn:aws:iam::111122223333:role/ExampleAgentRole" }
  }
}
```